When you want Claude Code to look through a project first and hold off on modifying it, begin the session with `claude --permission-mode plan`. That command selects plan mode, the permission mode suited to exploration ahead of changes. You don't have to prepare a sandbox, container, or VM to use it, because this setup has no isolation requirement.